A genealogy hobbyist leaves a Claude agent sorting through old ship passenger lists and wants a small command that reports its progress and then exits. Holding a live connection open is more than this script needs.

Claude Managed Agents lets a client poll a session, which means asking for its events on demand. With the Java SDK, polling is a for-each loop over the event list in the `client.beta()` namespace:

```java
for (var event : client.beta().sessions().events().list(session.id()).autoPager()) {
    System.out.println(event.type() + ": " + event);
}
```

`list(session.id())` selects the session, and `autoPager()` supplies the events for the loop to walk. Each printed line starts with the value of `event.type()`, followed by the event itself, so the hobbyist can scan down the left edge of the output to see what kind of event each one is.